Each Monday, the manager of an apartment building's resident portal wants a plain printout: every questionable comment, what was wrong with it, and why. The developer already has a Python function that sends all the comments to the Claude API in one prompt and returns the parsed JSON.

That function follows Anthropic's batch content moderation example, `batch_moderate_messages`, which uses `claude-haiku-4-5-20251001`. It takes the comment list and the unsafe categories, and its result has a `"violations"` array to loop over:

```python
response_obj = batch_moderate_messages(user_comments, unsafe_categories)

for violation in response_obj["violations"]:
    comment = user_comments[violation["id"]]
    categories = ", ".join(violation["categories"])
    explanation = violation["explanation"]
    print(comment, categories, explanation)
```

Because `"id"` is the comment's position in the batch, indexing `user_comments` with it recovers the original text. Joining `"categories"` gives a readable list, and `"explanation"` supplies the reason.